**Q: My understanding is that the close workbook from the Small Business plugin always has four tabs, including payroll. Is that right?**

A: Not always. The workbook that the `month-end-prep` skill in Anthropic's Small Business plugin exports, `close-packet-[YYYY-MM].xlsx`, has three sheets in every case. `P&L` holds the ledger's profit and loss data, formatted. `Reconciliation` shows matched and flagged transactions side by side. `Action Items` lists outstanding flags such as uncategorized items and missing receipts. The fourth sheet, `Payroll`, appears only when a payroll connector (Gusto or QuickBooks Payroll) is connected. It sets the payroll totals from Step 5a, the skill's payroll cross-check, beside the ledger's payroll expense and shows the delta between them.